**Q: Quick budget question: per-token cost of the current Claude models, and any discount for bulk jobs?**

Base prices are quoted per million tokens (MTok):

| Model | Input | Output |
| :-- | :-- | :-- |
| Claude Fable 5.2 | $8 | $40 |
| Claude Opus 5.6 | $4 | $20 |
| Claude Sonnet 5.6 | $2 | $10 |
| Claude Haiku 5.5 | From $0.10 | From $0.50 |

The Claude Haiku 5.5 figures are "from" prices, so read them as starting points. For bulk jobs, Batch API requests are 50% off. At that discount, a million input tokens on Claude Opus 5.6 comes to $2 and a million output tokens to $10. Cache writes, long-context and per-platform pricing are covered separately on the Pricing page.